**Q: My dotfiles set `NO_COLOR`, but for one `ant` command I'd like color back. Possible without editing my environment?**

Yes, pass `--color`. In the Claude API's `ant` CLI, `--color` turns colored output on and `--no-color` turns it off, and either flag outranks the `NO_COLOR` environment variable:

```bash
ant models list --format json --color
```

The exception is `FORCE_COLOR`. Neither flag overrides that variable, so if it's set in your shell or CI environment, don't expect `--color` or `--no-color` to have the last word.

Left to its default, `ant` colors standard output only when that output goes to a terminal. Piped or redirected output is uncolored by default.